**Comparing the tool groups in the Freshservice plugin for Claude**

The Claude marketplace listing for the Freshservice plugin names 24 tools. Sorting them by subject and by the verb that opens each name shows how the groups differ.

| Subject | Names beginning with `fetch` | Other names |
|---|---|---|
| Tickets | `fetchTicket`, `fetchTickets` | `createTicket`, `updateTicket` |
| Agents | `fetchAgent`, `fetchAgents` | none |
| Assets | `fetchAssets` | none |
| Solution articles and categories | `fetchSolutionCategories`, `fetchSolutionCategory`, `fetchSolutionArticles`, `fetchSolutionArticleSearch` | `createSolutionArticle`, `updateSolutionArticle` |
| Onboarding | `fetchOnboardingRequests`, `fetchOnboardingRequestForm` | `createOnboardingRequest` |
| Offboarding | `fetchOffboardingRequests`, `fetchOffboardingRequestTickets` | `createOffboardingRequest` |
| Service catalog | `fetchServiceCatalogItem`, `fetchServiceCatalogItems`, `fetchServiceCatalogItemSearch`, `fetchServiceCatalogCategories` | `placeRequestServiceCatalogItem` |

Solution articles and categories form the largest group, with six tools, followed by the service catalog with five and tickets with four. Onboarding and offboarding have three tools each, agents have two, and assets have one.

Tickets and solution articles are the only subjects with both a `create` tool and an `update` tool. Onboarding and offboarding each have a `create` tool and no `update` tool, and they differ in one place: onboarding has `fetchOnboardingRequestForm`, while offboarding has `fetchOffboardingRequestTickets`. Agents and assets are covered only by `fetch` tools. Search appears in two names, one for solution articles and one for service catalog items, and the service catalog is the only group that uses the verb `placeRequest`.